**My team already runs a lot of integrations on Workato, and a colleague told me the Workato plugin for Claude can only watch how our workflows are doing, without running or changing anything. Is that right?**

No, the plugin's listing in the Claude marketplace describes a wider range than that. Monitoring workflow performance is one of four capabilities that the listing names for the Workato plugin. The other three involve action: executing enterprise automation recipes ("recipes" being the listing's word for the automations that get run), managing integrations between business applications, and creating complex data transformations. According to the listing, all four are done through Workato's enterprise automation platform.